Hana tests software for a startup whose Python assistant runs on the Claude API. The developers have just wired in three functions that Claude can call, and her checks so far, like "What time is it?", each exercise only one.

To test a setup with multiple tools (functions that Claude asks the application to run), she should send a request that requires more than one of them. The reminder example in the Claude Academy course "Building with the Claude API" uses this message:

"Set a reminder for my doctors appointment. Its 177 days after Jan 1st, 2050."

The request forces two steps. Claude has to calculate the date using `add_duration_to_datetime`, and then set the reminder using `set_reminder`. In the course notebook, `set_reminder` prints "Setting the following reminder for 2050-06-27T00:00:00: Doctor's appointment", which gives Hana a concrete output to compare with her own run.